# What a four-field schema promises

An email is prose, and a database row has columns. Structured outputs in the Claude API bridge the two by making the response follow a JSON schema that travels with the request. The prompt says what to do, and the schema says what shape the answer takes.

Consider a message in which John Smith gives his address, mentions the Enterprise plan and asks for a demo. Three parts of an object schema fix the record. `properties` declares `name`, `email` and `plan_interest` as strings and `demo_requested` as a boolean. `required` lists all four, so none is omitted. `additionalProperties: false`, which every object must set, rules out a fifth key. In the Claude Ruby SDK the full call is short:

```ruby
client = Anthropic::Client.new

response = client.messages.create(
  model: Anthropic::Model::CLAUDE_OPUS_5_6,
  max_tokens: 1024,
  messages: [{ role: "user", content: "Extract the key information from this email: #{email}" }],
  output_config: {
    format: {
      type: "json_schema",
      schema: {
        type: "object",
        properties: {
          name: { type: "string" },
          email: { type: "string" },
          plan_interest: { type: "string" },
          demo_requested: { type: "boolean" }
        },
        required: ["name", "email", "plan_interest", "demo_requested"],
        additionalProperties: false
      }
    }
  }
)
```

Here symbols serve as hash keys, while the type names are strings, `required` is an array of strings, and `false` is a Ruby boolean. The reply from `claude-opus-5-6` is JSON with precisely the four declared keys, and the demo's day and time have no field to occupy.

The same schema carries over to other languages, because each SDK accepts it in that language's ordinary data form. PHP developers write an associative array, and Rust developers write a `json!({...})` value from `serde_json`. As in Ruby, it is placed in the `format` of the output config.